A clinical research coordinator is preparing training for a trial whose clinicians must answer a simple either-or question about each adverse event (AE): was it connected to the study product? She wants the criteria for each answer.

The binary example in the NIH/FDA protocol template of the clinical-trial-protocol skill (Anthropic's anthropics/healthcare repository) gives them as customizable text. An AE is **Related** if it is known to occur with the study intervention, if there is a reasonable possibility that the intervention caused it, or if there is a temporal relationship between intervention and event. Reasonable possibility means that there is evidence to suggest a causal relationship. An AE is **Not Related** if there is no reasonable possibility that administration caused it, if there is no temporal relationship between the intervention and event onset, or if an alternate etiology, meaning another cause, has been established.